To receive both PCM audio samples and real-time speech-to-text from Zoom RTMS, an integration asks for the bitmask value `9`. That number comes from combining the audio type (1) with the transcript type (8) by bitwise OR, written `1 | 8`. Rather than writing the raw number, the example in the Zoom plugin for Claude uses two named constants under `RTMSManager.MEDIA`:

```javascript
const mediaTypes = RTMSManager.MEDIA.AUDIO | RTMSManager.MEDIA.TRANSCRIPT;  // 9
```